# Briefing: Assembled's 20-Minute Switch to Claude

**Subject.** Assembled makes Assembled Assist, an AI agent and copilot for customer support teams. This briefing draws on Anthropic's case study of the company.

**The incident.** During a critical outage at a competitor, Assembled needed to switch its platform quickly to maintain service for enterprise customers. It moved to Claude in 20 minutes. Co-founder John Wang said: "We moved all LLM workflows over to Claude in real time, which was huge for us because we could ride out a five to six hour outage without disrupting our customers."

**Architecture.** Failover means shifting work to an alternative when one system fails. Assembled Assist has a multi-model architecture enabling seamless failover during outages, and the case study also lists a secure failover architecture for enterprise reliability.

**Assessment afterward.** Wang reported that Claude performed so well that Assembled was reevaluating its entire model infrastructure. "The reasoning capabilities are significantly better, and the conversational tone feels much more natural even out of the box," he said, without naming a model version. The case study gives superior reasoning, reliability and natural conversational tone as the company's grounds for selecting Claude, and says the outage tested those qualities.

**Internal use.** Assembled found value in Claude outside customer support too. It used Claude extensively to help train its sales team on the product, and early on the salespeople answered product questions during calls with the Claude Slack bot. Wang said this was effective enough that all employees now get a monthly LLM budget. They may choose any AI model, and by his account many prefer Claude for its natural, empathetic interactions.